**I've always understood that a Claude Console API key belongs to exactly one Workspace, so I need a separate key for each. Is that still the case?**

That holds for Workspace keys, which are now legacy: such a key works only in the Workspace where it was created. Personal keys and service account keys are more flexible, because each one is scoped either to a single Workspace or to the organization. A key with organization scope works in several Workspaces. If you need one key to cover more than one Workspace in the Claude Console, an organization-scoped personal or service account key is the kind that does it.